**Which Bedrock models need no `[1m]` suffix in Claude Code**

Select a Fable model, Sonnet 5 or later, or Opus 4.7 or later in Claude Code on Amazon Bedrock, and the plain model ID is enough for the large window. That is true whether requests go to the Invoke API or to Mantle, the Bedrock endpoint with the native Anthropic API shape. Haiku 5.5 behaves this way on the Invoke API. These models run with the 1M token context window by default, although versions of Claude Code earlier than v2.1.287 required the suffix for Fable and Opus 4.7 and later on the Invoke API.